The GenAI semantic conventions supply attributes that the Claude API and the Anthropic SDK put on their OpenTelemetry spans. A span is one step in a traced request, such as a model request or a tool use. Because the spans carry these attributes, an observability platform that supports the conventions can recognize them without extra setup.